Skill 8: Integration and Synthesis is the final individual skill within the scientific-problem-selection skill of the Bio-Research plugin, which lives in the GitHub repository anthropics/knowledge-work-plugins. Its job is to synthesize all of the previous skills into a coherent project plan and a communication strategy. The researcher who works through it ends up with a complete package meant to demonstrate thoughtful problem selection and rigorous planning.